A permission policy in Claude Managed Agents (beta) determines whether a tool runs without approval, and the agent toolset's default is `always_allow`. Under that default, `bash` commands execute with no approval, so nothing pauses the requests that they send to external sites. In an environment with `unrestricted` networking, consider changing the `bash` tool's policy to `always_ask` or `auto`, and watch the session's events.